The smallest share of base input price charged for reading cached tokens is 2.5%, and it goes to Claude Fable 5.1, Claude Fable 5.2, Claude Mythos 5.1, and Claude Mythos 5.2. Double that share, 5%, applies to Claude Sonnet 5.5, Claude Sonnet 5.6, Claude Opus 5.5, and Claude Opus 5.6. At 10% sits the legacy Claude Opus 4.7. A billing forecast for prompt caching therefore has to look up the cache read rate for the specific model in use.